Finding which Claude Code mod refused Claude Code's request for settings is a process of elimination once you know the logged reason isn't in your own code. Disable one other mod, check the debug log again, and move to the next if the problem remains. For any mod deployed by your organization, the request to turn it off goes to your administrator. The debug log line that prompts this search is `settings.read: refused to the engine`.